An SSH host alias in a remote's address is one reason that Claude Code's `/ship` command goes to the review, commits nothing, and prints no `/ship didn't commit or push` message. It applies to remotes on gitlab.com, bitbucket.org, and Azure DevOps. Fix the remote first by switching it to its `https` address, which on GitLab ends in `.git`. After that, push the branch yourself.